**Reading the advisor cap benchmark: an exercise**

The advisor tool (`advisor_20260301`, beta) lets an executor model consult a stronger advisor model during generation. In the Messages API, `max_tokens` on the tool definition caps the advisor's output per call. Anthropic measured three settings on a hard reasoning benchmark with n = 40 per configuration.

| `max_tokens` | Mean advisor output tokens | Calls truncated |
| --- | --- | --- |
| unset | ~4,200 to 5,900 | n/a |
| 2048 | ~630 to 840 | ~0% |
| 1024 | ~370 to 480 | ~10% |

**1. The means sit far below the caps. What explains that?** The cap is more than a cutoff. The server tells the advisor how many tokens it has left, and the advisor fits its response to that budget.

**2. Which row is the recommended start?** `max_tokens: 2048`. It reduced mean output about 7x with almost no truncation and no detectable loss of quality. The 1024 row saved more, about 10x, but roughly one call in ten was truncated.

**3. Could you add a row for 512?** No, since 1024 is the minimum value. At the other end, a value above the advisor model's own output cap returns a 400 error.

**4. Should you forecast 5,000 tokens for every uncapped call?** Not in general. Hard reasoning draws much longer advice than lighter workloads, where 1,400 to 1,800 tokens is typical. The table sizes the savings ratio and is not a universal baseline.

**5. Does the table prove that accuracy is identical?** It shows only that accuracy differences were within noise at this sample size. Validate the setting on your own workload.